Victor manages a records office that uses Claude for government. He chose a starting model for his clerks, but several of them picked another model in Claude Desktop's model picker, and his choice doesn't apply to them. He wants every new piece of work to begin on the model he chose.

On a self-managed seat tier (a bundle of model access and spend limits that the organization creates itself), **Default model** applies only to users who haven't picked a model or effort level. The option that fits is **Always start with the default model**, which starts every new chat, task, and Code session on the tier's default model. It requires a **Default model** to be set and Claude Desktop 2.110.0 or later. As an organization owner, Victor goes to **People > Tiers**, opens the tier, and selects the option in its **Edit** form.